Before asking Claude to pull data from a dashboard that needs a login, the user should sign in to it in the browser. One login is enough, because Claude operates in the session that the user has already authenticated. Signing in is a step that Claude can't perform for the user. This requirement applies to Claude in Chrome, the product that lets Claude read, click and navigate websites in the Chrome browser.